**I'd like to avoid opening another host just for one Go library. The download itself succeeds, then verification fails. Any lighter fix?**

There is. In a Claude Managed Agents cloud sandbox (beta) with `limited` networking, a module from a host outside Anthropic's well-known public list can still come from `proxy.golang.org` if that version is already cached there. The checksum lookup is then the only failure. Have the agent run:

```bash
go env -w GONOSUMDB=go.example.com
```

You need neither an `allowed_hosts` entry for `go.example.com` nor a `GOPRIVATE` setting. The cost is that Go no longer verifies the module against `sum.golang.org`, so use this only for a host you trust. If the session also sets `GOPRIVATE` for other modules, include every `GOPRIVATE` host in `GONOSUMDB` too.